# Reference note: how beta headers change compaction on a message thread

A Claude API message thread is an append-only conversation that the API stores. With threshold compaction (beta), the API stops at a token trigger and returns a `compaction` block, from which you create a new thread. Every request of such a thread sends the `compact_20260112` edit along with `message-threads-2026-08-12` and `compact-2026-01-12`. Two other beta headers alter the result.

**`task-budgets-2026-03-13`** enables task budgets and doesn't belong on a thread that uses this edit. Under this header the block might include a value in `encrypted_content`. The API answers a create request built on such a block but doesn't store it. To have both task budgets and the edit, omit `thread` and send the conversation itself.

**`compact-2026-09-04`** affects what happens when a thread is created from a block whose `content` is `null`, meaning that no summary was written. Without this header, the API disregards the block, raises no error and starts a thread that contains nothing of the earlier conversation. With it, the same request returns a 400 error. Neither outcome gives you a usable continuation, so test `content` before creating the thread.

Omitting `thread` is also one of the recoveries for that `null` case. The full conversation goes out as an ordinary request, which accepts `instructions`, a field that the thread form of the edit doesn't allow. Resending the same request is another recovery, and writing your own summary is a third. The third is unsafe while an async tool call is still running: the resulting thread wouldn't include the call, so its later results would have nothing to answer. When a call is running and `stop_reason` is `"refusal"`, send the full conversation without `thread`.